**Auto memory in Claude Code**

Auto memory is the model-written memory system in Claude Code. It holds learnings and patterns that Claude writes itself, including build commands, debugging insights and preferences discovered from corrections. Auto memory complements CLAUDE.md files, the other memory system in Claude Code, in which the developer writes instructions and rules and checks them into source control. Both systems serve cross-session persistence, and the difference between them is who does the writing.